Adversarial verification, the completeness critic and multiphase sequencing are the quality patterns named in the description of `Workflow`, the custom parallel-agent tool in Anthropic's Python orchestration mode example for the Claude API (`claude-opus-5-6`). In adversarial verification, a second wave of agents checks the first wave's findings against the source material. A completeness critic is a single agent that hunts for whatever the others missed. Multiphase sequencing issues understand, design, implement and review as separate workflow calls, with results read between phases.